Declining or passing over a portfolio save is reversible within the conversation. Once the closing chat line has told the advisor that the analytics run only on a saved portfolio, a later request for them, or a belated yes, counts as informed agreement. The steps that follow are to save the holdings in the portfolio analytics platform, such as BlackRock Advisor Center, run the analytics, and merge the results into the prep document that already exists, the way an accepted further read is added. The `/pre-meeting` skill of Anthropic's Claude for Financial Advisors plugin gives Claude this instruction.